`chronograph-cashflow-forecast` is part of the Chronograph LP plugin in the Claude marketplace. It forecasts private capital cashflows at the LP level, LP meaning limited partner, the investor in a fund. Its scope is existing portfolios. The forecast draws on Chronograph MCP data and applies a Takahashi-Alexander style model. The plugin lists it both as a component and as an agent of the same name.